**Nothing in my prompt changed, but after Claude thinks for ages on a hard task, the next request misses the cache. What gives?**

The cache entry may simply have expired. A task with long thinking can run past the lifetime of the Claude API's 5-minute prompt cache, so the stored content may be gone by the time your follow-up arrives. Switch to the 1-hour cache duration, which keeps hits across tasks like these.

Before settling on timing as the cause, confirm that the thinking settings really are the same on both requests. A changed `thinking.type` or `budget_tokens` misses the message cache, and a changed top-level effort can miss it as well.